# Decision guide: choosing a Claude Code status line as a Windows user

The status line is a customizable bar at the bottom of Claude Code that displays a script's output. Three decisions shape it.

**Adopt a configuration or write one?** The community projects [ccstatusline](https://github.com/sirmalloc/ccstatusline) and [starship-claude](https://github.com/martinemde/starship-claude) offer pre-built configurations with themes and additional features. They are worth a look when you want a themed bar. Writing your own script suits a bar with a few fields you select yourself.

**Which language?** Find out whether Git Bash is on the machine. If it is installed, Claude Code runs status line commands through Git Bash, and a Bash script can run directly. If it is absent, commands go through PowerShell. A PowerShell script invoked via `powershell` works in both situations. Such a script converts the JSON session data on stdin into an object, reads fields as properties and prints with `Write-Host`:

```powershell
$input_json = $input | Out-String | ConvertFrom-Json
$cwd = $input_json.cwd
$model = $input_json.model.display_name
$used = $input_json.context_window.used_percentage
$dirname = Split-Path $cwd -Leaf
Write-Host "$dirname [$model] ctx: $used%"
```

**How much should it show?** Width is limited, so long output may get cut off or wrap awkwardly. The script above prints only the last folder of the path, which keeps the line short. Each extra field also has a time cost if it needs a slow command. Claude Code runs the script frequently during active sessions, and something like `git status` can introduce lag. If git information matters to you, include it but cache the result rather than recomputing it on every run.